**If I hit stop mid-task, does the agent roll back its work?**

I assumed interrupting would act like cancelling a transaction.

**Answer:** There is no rollback. In Claude Managed Agents (beta), an interrupt does not undo anything the agent already did or sent.

To begin stopping an agent, send the `user.interrupt` event by itself. The model response stops immediately, but a tool call that is already running can finish first. The session then moves to `idle`, unless a workflow run keeps it `running`.

The session is halted, not ended: your next message resumes it. If the agent sent data or changed a record before the interrupt arrived, that effect remains in place.